**Showing memory operations in an SDK renderer**

An interface that renders output from the Claude Agent SDK for TypeScript may want to show users the memory operations taking place. Release 0.2.105 provided two sources of information for this purpose. The `system/init` message began carrying `memory_paths`, and the SDK gained a new event, named `system/memory_recall`, for renderers to surface.